Flutter Video Sessions is a use case in the partner-built Zoom plugin for Claude, which lives in the anthropics/knowledge-work-plugins GitHub repository. The plugin helps with planning, building and debugging Zoom integrations, and this particular use case describes the flow to follow when a developer is building custom real-time video sessions in a Flutter mobile app. Its file sits at `partner-built/zoom-plugin/skills/general/use-cases/flutter-video-sessions.md`.